Tomás is writing a small helper function for a logistics company's internal tools. The helper should open a live feed of one conversation thread that an agent is working in, and he needs to decide which arguments the function takes.

The call behind his helper is Stream Session Thread Events, a beta Managed Agents endpoint of the Claude API that streams one thread's events as server-sent events. Its route has two path parameters, and both are strings: `session_id` identifies the session, and `thread_id` identifies the thread inside it.

```
GET /v1/sessions/{session_id}/threads/{thread_id}/stream
```

A thread ID alone does not fill the route, so Tomás gives his helper two string arguments. It places the session's ID after `/v1/sessions/` and the thread's ID after `/threads/`, then ends the path with `/stream`.